A user profile ID, sent on a company's Claude API requests, gives a safety enforcement action somewhere to land other than the platform's whole organization. Take a platform that serves Company A and Company B through one organization and sends each company's own profile ID on that company's requests. Should Company A's requests lead to a restriction or a ban, the action can apply to Company A's user profile. In the case where it does apply there, Company B's requests are unaffected.